**`CMA_STORE__CREDENTIALS_ENCRYPTION_KEYS_RETIRING` and uninstalling**

`CMA_STORE__CREDENTIALS_ENCRYPTION_KEYS_RETIRING` holds earlier encryption keys for a self-hosted Claude Managed Agents server. If you plan to use an outside database again after uninstalling from Kubernetes, copy any keys in it first, together with the current encryption key and the database password. These values live in the Secrets `cma-server-db` and `cma-server-keys`, which the uninstall deletes with their namespace. A server values file containing `earlierNames: true` means that the two Secrets go by their earlier object names, so look for those.